A facilities coordinator at an architecture firm opens and closes meeting spaces as teams move floors. She wants a small tool that enrolls a room in the company phone system, checks it, changes it and later takes it out.

Four OAuth scopes (permission strings for Zoom API endpoints) match those four steps, according to the granular scopes reference in the Zoom plugin, a partner-built Claude plugin in Anthropic's knowledge-work-plugins repository. Adding a Zoom Room to Zoom Phone uses `phone:write:room`. Getting a Zoom Room under a Zoom Phone license uses `phone:read:room`, updating it uses `phone:update:room`, and removing it from a Zoom Phone account uses `phone:delete:room`. Each is listed only with an `:admin` or `:master` suffix. With the `:admin` forms, her tool's set is:

```
phone:write:room:admin
phone:read:room:admin
phone:update:room:admin
phone:delete:room:admin
```